**Q: In my TypeScript hook for the Claude Agent SDK, I expected `tool_input` to be fully typed, but I can't read `file_path` from it. Did I import something wrong?**

Your imports probably aren't the problem: the SDK types `tool_input` as `unknown`, so you cast it before reading its properties. Two casts are involved. First cast `input` to the specific hook type, such as `PreToolUseHookInput`, for type safety. Then cast `tool_input`, for example to `Record<string, unknown>`:

```typescript
import { HookCallback, PreToolUseHookInput } from "@anthropic-ai/claude-agent-sdk";

const protectEnvFiles: HookCallback = async (input, toolUseID, { signal }) => {
  const preInput = input as PreToolUseHookInput;
  const toolInput = preInput.tool_input as Record<string, unknown>;
  const filePath = toolInput?.file_path as string;
  console.log(filePath);
  return {};
};
```

After the second cast, `file_path` can be read and treated as a string.